**Must I adopt the Anthropic SDK just to link Managed Agents spans to my traces?**

No. From another client, copy the current span's trace context into the request headers. The Claude API reads it from the W3C `traceparent` header and nests its spans under yours. This Python example sends a user message to a session, with the Managed Agents beta header:

```python
import os
import httpx2
from opentelemetry.trace.propagation.tracecontext import TraceContextTextMapPropagator

headers = {
    "x-api-key": os.environ["ANTHROPIC_API_KEY"],
    "anthropic-version": "2026-10-21",
    "anthropic-beta": "managed-agents-2026-04-01",
    "content-type": "application/json",
}
TraceContextTextMapPropagator().inject(headers)

httpx2.post(
    f"https://api.anthropic.com/v1/sessions/{os.environ['SESSION_ID']}/events",
    headers=headers,
    json={
        "events": [
            {
                "type": "user.message",
                "content": [{"type": "text", "text": "Summarize the open issues"}],
            },
        ],
    },
)
```

Injecting also applies when you create a session. If the header's sampled flag is off, the API emits no spans for that request.